Some tool calls in a Claude Managed Agents (beta) session may halt and wait for the application's approval, and the code reading the event stream has to respond to them. Allowing every paused call is never the right response. This pausing can occur under the `auto` permission policy, which a Rust program makes the agent toolset's default like so, using types from `anthropic::types::beta::agents`:

```rust
let defaults = BetaManagedAgentsAgentToolsetDefaultConfigParams::new()
    .permission_policy(BetaManagedAgentsPermissionPolicy::auto());
let toolset = BetaManagedAgentsAgentToolset20260401Params::new().default_config(defaults);
```